**`anthropic.messages.batches.<method>` spans**

`anthropic.messages.batches.<method>` is the name pattern for OpenTelemetry spans that cover Message Batches API requests. The Anthropic SDK and the Claude API each emit one. Their span kind and parent follow the same rules as `anthropic.messages.create`. The SDK span has the API span for that request as its child, and the API span has no children beneath it.